Per-token streaming with tools, without the tool runner

Two conditions together lead a Python developer on the Claude API to write the tool loop by hand: output must stream token by token with tools involved, and the SDK's beta tool runner is not in use. The runner can stream too, so streaming alone is not a reason to go manual. In the hand-written loop, each user-defined tool definition sets `"eager_input_streaming": True`, and input fragments arrive immediately as `input_json` events.

```python
# every user-defined entry in tools has "eager_input_streaming": True
with client.messages.stream(
    model="claude-opus-5-6",
    max_tokens=64000,
    tools=tools,
    messages=messages,
) as stream:
    for event in stream:
        if event.type == "input_json":
            print(event.partial_json, end="", flush=True)
```